A chess-training app asks Claude to run an exhaustive search over endgame positions, and the deepest searches never return results. The time limits of the Claude API's code execution tool explain the symptom. A tool call that runs past the maximum execution time returns an `execution_time_exceeded` error, which appears as the `error_code` in the tool result.

A second limit applies with programmatic tool calling, the feature for calling tools from within the sandbox. There, each REPL cell (one piece of code run in the interactive interpreter) also has a 90-second wall-clock limit. Programmatic tool calling comes with `code_execution_20260120` and later versions, and it isn't available on Claude Haiku 4.5.

The developer can check for `execution_time_exceeded` to spot overlong searches. When the app uses programmatic tool calling, he can prompt Claude to split the search into pieces that each finish within 90 seconds.